**How to set your privacy choices on anthropic.com and claude.ai**

Anthropic offers three ways to control how and when your personal data is shared or used on its websites. Pick the one that matches where you are.

**From the main website, anthropic.com**
1. Scroll to the footer of the page.
2. Click "Terms and policies > Privacy choices".

**From claude.ai**
1. Open the overflow menu.
2. Click "Settings > Help > Your privacy choices".

**From your browser**
1. Enable global privacy controls in the browser you use to visit Anthropic websites.

The two link labels differ slightly. The anthropic.com footer says "Privacy choices" and places it under "Terms and policies", whereas claude.ai says "Your privacy choices" and places it under Settings and then Help. Someone who looks for "Terms and policies" after reading claude.ai instructions, or the reverse, is following the path for the other site.

**What stays in place**

One category of cookie, called necessary cookies, cannot be refused. These cookies provide the basic functionality of Anthropic's Services, for example authentication, security and site preferences. The cookie opt-out preference counts as one of those site preferences, so it belongs to the necessary category. The other two categories, analytics cookies and marketing cookies, are not necessary to deliver the Services, and Anthropic directs visitors to its privacy choices or to global privacy controls in connection with both.